**Q: Am I right that /plugin-dev:create-plugin shows me a plan of the plugin's parts to approve before it designs them in detail?**

Yes, that is Phase 2, Component Planning. The plugin-dev command says Claude must load the plugin-structure skill with the Skill tool before this phase, to understand the component types. For each type needed, Claude identifies how many there are, what each does and its rough triggering or usage patterns, then presents a table like the command's own example:

```
| Component Type | Count | Purpose |
|---|---|---|
| Skills | 5 | Hook patterns, MCP usage, deploy, configure, validate |
| Agents | 1 | Autonomous validation |
| Hooks | 0 | Not needed |
| MCP | 1 | Database integration |
```

You then confirm or adjust it.